A support engineer helps a contractor whose laptop runs an old Claude Code build. Every request returns `Usage credits required for 1M context`, and even `/compact`, the command that shortens the conversation, fails with the same error.

On versions before v2.1.172, this error repeated on every subsequent request, including `/compact`. The way to recover on those versions is to run `/clear`.

The engineer also notices that the contractor's message reads differently from her own. Before v2.1.268, it ended with this text and didn't mention restarting:

```text
run /usage-credits to turn them on, or /model to switch to standard context
```

The newer wording adds that usage credits take effect after you restart Claude Code. The error itself means the request needs the 1M-token extended context window, which the plan includes only through usage credits.